**Does the Craft.io MCP server for Claude have dedicated tools for customer feedback? I believe it does, separate from the backlog ones.**

That's correct. Craft.io's page in the Claude marketplace lists feedback tools apart from work item tools such as `create_item` and `list_items`. The customer feedback tools include these six:

```
create_feedback
get_feedback_item
list_feedback_items
add_feedback_comment
bulk_update_feedback_items
bulk_manage_feedback_connections
```

The names show the range: creating feedback, fetching one feedback item, listing feedback items and commenting on feedback, plus two bulk tools, `bulk_update_feedback_items` for updates and `bulk_manage_feedback_connections` for feedback connections. Craft.io's listing describes a matching feedback triage capability that connects insights directly to work items.